**Q: Our ticket tool has `toolPolicy` set to `"allow"`, yet Auto mode blocked a call in the Claude tab. Doesn't "allow" skip the review?**

It doesn't. In Claude Desktop on 3P, the Auto mode safety classifier in the Claude tab reviews, and can block, calls to connector tools whose `toolPolicy` in `managedMcpServers` is `"allow"`. To skip that review, add a `permissions.allow` rule to your Claude Code managed settings, beside any `autoMode` block:

```json
{
  "parentSettingsBehavior": "merge",
  "permissions": {
    "allow": ["mcp__tickets__create_ticket"]
  }
}
```

Claude then runs the tool unreviewed, whatever the arguments, even if the server marks it destructive. A `permissions.ask` or `permissions.deny` rule for it still applies. List only tools you'd let run unattended, and leave destructive ones out.